**Plot rules for the simulation figures in Clinical Trial Forecast?**

There are four, set by the simulation brief that Anthropic's Clinical Trial Forecast skill gives to the agent building the Monte Carlo model. The figures are saved as `figures/*.png` and made with matplotlib. Each figure shows one idea. Axis labels carry units. Titles state the takeaway, which means that the title says what the plot shows about the result. These figures are one of five deliverables from the step, alongside `simulate.py`, `results.json`, `sim_report.md` and `run_log.txt`.